**We deny `Read(./.env)` and `Read(./secrets/**)` in our org's Claude Code settings. Can anything still get at those files?**

Yes. With `Read` deny rules alone, programs such as scripts and MCP servers can still open the denied files. Take these rules in your server-managed settings, the configuration that Claude for Teams and Claude for Enterprise organizations deliver from the claude.ai console:

```json
{
  "permissions": {
    "deny": [
      "Read(./.env)",
      "Read(./.env.*)",
      "Read(./secrets/**)"
    ]
  }
}
```

They don't prevent a script, or an MCP (Model Context Protocol) server that a developer runs, from opening `./.env` itself. To limit which MCP servers your developers can run in Claude Code, set a managed MCP allowlist.